A chief operating officer asks her head of talent for a monthly view of how hiring is going, and he has to decide which numbers belong in it. Anthropic's HR plugin, in the repository anthropics/knowledge-work-plugins, offers a short list through its `recruiting-pipeline` skill. The skill names five recruiting metrics to track:

- Pipeline velocity
- Conversion rates
- Source effectiveness
- Offer acceptance rate
- Time to fill

Each one looks at a different part of hiring. Pipeline velocity counts days per stage, conversion rates show stage-to-stage drop-off, and source effectiveness shows which channels produce hires. Offer acceptance rate compares offers extended with offers accepted, while time to fill counts the days from an open requisition to an accepted offer. The head of talent can use the five names as the headings of his report.